**Post-incident summary: an overspent session and a second run**

*Environment:* self-hosted Claude Managed Agents on Kubernetes, with dynamic workflows (beta) enabled. Under this feature an agent writes a script that starts many agents, and the server executes it in the background as a workflow run.

**What happened.** A client gave its session a budget of "500", which is $5 because the amount is in cents. While the run was in progress, the on-call engineer was told that the task had the wrong inputs and listed the open runs to get the session ID and run ID:

```bash
kubectl -n cma-server exec deployment/cma-server -- /usr/local/bin/cma-server sched -config /etc/cma-server/config.yaml runs
```

This cluster used the current object names. A server values file with `earlierNames: true` would have required the earlier object names in the command.

The engineer repeated the command with `end-run <session-id> <run-id>` in place of `runs`. The session's agent then started another run, and that run carried the session well past $5.

**Why.** Ending a run is permanent, because an ended run can't be resumed, but it leaves the session's agent free to start a new one. The overspend was also expected behavior. At the budget, each running agent finishes the model request that it has in progress, so a small budget can be exceeded several times over.

**Actions.**

1. To stop a session's work for good, use `end-run <session-id> --all`, save any needed files, and then archive the session.
2. To shrink future overruns, let fewer agents work at once. Lower `workflows.max_live_threads_per_run`, which covers each new run, and `workflows.max_live_threads`, which covers all of a session's runs. Both go in the settings file, and the change must be applied.